Linked billing has two different refusal signals for features that can't bill a customer. The feature, in beta on the Claude API, lets a customer's linked Claude organization pay for requests from your app. If a customer-billed request uses billable code execution features, the API refuses it with a 400. If a customer-billed request sits inside a message batch, the refusal appears on that request alone, as an `errored` result with an `invalid_request_error`, and the rest of the batch runs as usual.